**Our deployment is the Google managed version of Claude Models on Google Cloud. I expected Claude Opus 4.8 to qualify for customer EFS there. Did I miss a step?**

No step will add it, because Claude Opus 4.8 isn't among that platform's supported models. On Claude Models on Google Cloud (Google managed), Enterprise Frontier Safeguards (EFS) for customer traffic supports only Claude Fable 5.2, Claude Fable 5.1 and Claude Fable 5, through the Messages API, in beta.

If a Fable model suits your product, start with the setup steps for the Google managed platform, which you follow instead of the Claude Platform steps. EFS lets eligible customers use those models with safety data in a bucket that you or they hold.